**How to get ready for Enterprise Frontier Safeguards setup on Claude Models on Google Cloud (Anthropic managed)**

Complete these steps before you configure Enterprise Frontier Safeguards (EFS, in beta).

1. **Confirm approval.** EFS goes only to eligible organizations. If Anthropic hasn't approved yours, apply first. EFS is limited to internal use unless Anthropic approves your company to offer it to customers. Some Anthropic access programs can't be combined with it, so tell your account team or Anthropic support which ones your organizations use. The Cyber Verification Program is compatible.
2. **Collect the prerequisites.** You need `roles/claude.admin` on the Google Cloud project whose organization will use EFS, and the organization needs access to EFS. To bring your own encryption key, customer-managed keys must also be turned on for the organization.
3. **Open the Claude Console from Google Cloud.** In the Google Cloud console, go to Claude Platform, select your project, select **Anthropic managed**, and click **Open Claude Console**.
4. **Verify the organization.** A link to the Claude Console opens in whatever Anthropic organization your browser is signed in to. Go to **Settings** > **Organization** and read **Google Cloud project number**. It must show your project's number, not its ID. If the row is absent, you are probably in a different organization.
5. **Settle your plan.** Some choices are permanent, so decide on workspaces, bucket location and people now.

With those steps done, the setup itself has three parts in order: adding the storage bucket and encryption key, turning on EFS for a workspace, and checking the result.